The EDR sensor integration for Claude Cowork lets admins run an endpoint detection and response (EDR) sensor inside the local virtual machine where Cowork executes shell commands and code. It is in beta and offered on Team and Enterprise plans. Supported platforms are Claude Desktop on macOS and Claude Desktop on Windows. The integration is also available for Claude Desktop connected to Amazon Bedrock, Google Cloud Vertex AI, or Microsoft Foundry.